# Reference card: tab members and entry fields of `browser_toolset_20260801`

One `browser_toolset_20260801` entry in the `tools` array of a Messages API request gives Claude the browser use tool, a set of member tools that the application executes in its own browser. The tool is stable on the Claude API and isn't currently available in Claude Managed Agents.

## Fields on the entry

In addition to `type`, three fields are accepted: `configs`, `cache_control`, and `allowed_callers`. The keys of `configs` are member names, and the value under each name can hold two settings.

| Setting | What it controls | Default |
| --- | --- | --- |
| `enabled` | Whether Claude is offered the member | `true`, but `false` for `javascript_exec`, `file_upload`, `read_console`, and `read_network` |
| `defer_loading` | Whether the toolset's definition is deferred for tool search | `false` |

## Tab members

All four tab members are on by default.

| Purpose | Member | Input |
| --- | --- | --- |
| Open a tab, which becomes the active one | `new_tab` | none |
| Report which tabs exist | `list_tabs` | none |
| Bring a tab to active status | `switch_tab` | `tab_id`, required |
| Close a tab | `close_tab` | `tab_id`, required |

## What a successful tab call returns

The result holds a single `browser_state` block, the content block in which the application reports its open tabs. No text and no image goes with it. After `switch_tab` with `tab_id` set to `tab-2`, the block could be:

```json
{
  "type": "browser_state",
  "tabs": [
    { "tab_id": "tab-1", "title": "Documentation", "url": "https://example.com/docs" },
    {
      "tab_id": "tab-2",
      "title": "Pricing",
      "url": "https://example.com/pricing",
      "active": true
    }
  ]
}
```